# Troubleshooting: the agent started working after I unpaused it, and nobody sent a message

**Applies to:** self-hosted Claude Managed Agents servers.

**Symptom.** You sent the unpause request, the agent became `active`, and tool calls or new sessions appeared without any message from your application.

**Expected behavior.** After an unpause, each session that belongs to the agent waits for a message or for the answer to an open call. The causes below explain activity without one.

### Cause 1: You unpaused too early

If the agent was still `pausing`, a worker can run an open tool call with no client message, or the agent can answer a message sent earlier. Next time, poll until the type is `paused`. With the Python SDK:

```python
client = Anthropic()

agent = client.beta.agents.retrieve("agent_local_011CYm1BLqPXpQRk5khsSXrs")
print(agent.to_dict().get("status"))
```

Custom tool calls and calls awaiting approval can still be open at that point.

### Cause 2: A workflow run ended

When one of a session's workflow runs ends after the unpause, for example on reaching its time limit, the agent can begin a turn unprompted. Prevent it by ending each session's runs before you unpause and waiting until they disappear from the list of open runs.

### Cause 3: A scheduled deployment fired

If the activity is in new sessions, look at the agent's scheduled deployments. They go back to starting sessions once the agent is unpaused. Pause or archive the ones that shouldn't run, and do so before sending the unpause request.

### Cause 4: A coordinator uses the agent

A coordinator is an agent that lists yours as a subagent. Its session doesn't have to wait for a message from you, and it can run your agent's work as soon as the pause is lifted.